The HIPAA configuration, a Claude Enterprise organization setting that brings Claude Code (local mode) and Cowork (local mode) under Anthropic's Business Associate Agreement (BAA), disables the export, sharing, and feedback features that send session content out of those products. Members can't publish or share artifacts, including through public links. They can't export session transcripts from Claude Desktop or upload files from a Claude Code session to their Claude account. Feedback, bug reports, ratings, and surveys are off, as are crash and error reports to third-party tools. OpenTelemetry export stays available.